Several of Ingrid's delegated code-review tasks keep dying halfway through a cryptography library with `Agent terminated early due to an API error`. Her workaround has been to copy each failed task into the main chat and run it by hand.

Those tasks run in Claude Code subagents, which Claude starts with the Agent tool. Ingrid had chosen **Ask each time**, and a subagent doesn't pause to ask when a safety classifier flags its request, so it can fail instead. To let subagents move to a fallback model, she runs `/config`, selects **Switch models when a message is flagged**, and chooses **Switch automatically**.

One choice governs both places: her main conversation then switches models without asking too. A subagent can also still fail with the same error when no fallback model is available for the flagged request.